Defining an agent on Claude Managed Agents and running it are separate matters. A developer writes the agent's configuration once and can then run it repeatedly, with Anthropic operating the agent loop on every occasion. Each of those individual runs has its own name on the platform: it is called a session, and it is set up with the `sessions.create()` call.